So that a saved provider API key still opens after an update, Claude Desktop on macOS can hold its update restart for as long as 72 hours while the keychain is locked. Third-party (3P) deployments received this wait in v5.11492.0 on 2026-11-12. It applies only when no number of hours is configured. Once an administrator puts a number in `autoUpdaterEnforcementHours` or `installedUpdateEnforcementHours`, the restart goes ahead on that timing whether or not the keychain is locked.